**Launches that reach new regulatory ground**

Rules for regulated sectors and jurisdictions shift often, so a launch review of them should cite controlling primary sources and confirm they are current. The need arises when a release touches a regulated audience, a sector such as insurance, employment, health, advertising, telecommunications, financial services or children and students, or a jurisdiction such as the EU, the UK, or US federal or state law. Export controls and accessibility may also matter. If the same users, sectors and jurisdictions apply as for the existing product, nothing is new and the step is skipped. In Anthropic's product-legal plugin, this is the launch framework's regulatory / sector-specific category.